**Q: I run a small YouTube channel and I'm forever checking on three or four rivals. Could Claude look at my own numbers and keep track of those rivals if I add vidIQ?**

Both jobs are described in vidIQ's Claude marketplace listing. For your own numbers, the listing says the vidIQ connector lets Claude analyze connected channels with YouTube Analytics, so that capability applies to a channel that has been connected. For your rivals, the listing says the connector lets Claude manage competitor watchlists, which are lists of the competitors you want to follow. Separately, it names competitors among the YouTube subjects that Claude can research through vidIQ.